# Design note: recording eligibility list versions from the Claude API

**Context.** Our platform is approved by Anthropic to call Get Eligibility List, a beta endpoint of the Claude API that no unapproved platform can use. We need to decide what to store about each version that we read.

**What a version is.** A `BetaEligibilityList` object stands for one version of an eligibility list. The version holds the organizations that, by Anthropic's determination, meet the definition in one of Anthropic's policies.

**Decision 1: key records by `id`.** A version never changes. A record saved under an ID such as `elst_011CZkZEw1jJdr7oATSiWoB2` therefore stays accurate, and we need no logic for updating it.

**Decision 2: treat each version as self-contained.** Every version is complete and is a single file. We do not merge one version with another or assemble a version from parts.

**Decision 3: keep the file description.** In the example 200 response, `file` is an object with two entries, a `sha256` hash and a `size_bytes` size:

```json
{
  "sha256": "9f86d081884c7d659a2feaa0c55ad015a3bf4f1b2b0b822cd15d6c15b0f00a08",
  "size_bytes": 5641440
}
```

Because a version has exactly one file, our table needs one hash column and one size column per row.

**Decision 4: store the surrounding fields.** The same example response includes `policy`, with the value `"efs_edc_20261119"`, and the timestamp `created_at`, with the value `"2026-11-20T17:00:00Z"`. We keep both beside the ID, so that a row shows the version's policy value and its timestamp. The `type` field reads `"eligibility_list"` in that response, and our parser checks it before saving a row.